**A full URL shows up mid-stream: run it now?**

Not yet. While a response streams, your application may already hold all the arguments for the first browser call, such as `{"url": "https://example.com/docs"}`. With Claude's browser use tool (`browser_toolset_20260801`), the batch of calls in a turn is executed after the turn has finished arriving. The arguments look finished early because browser members deliver their `input` unsplit, as one complete `input_json_delta`.